**What app type and event do I need for live media from ordinary Zoom meetings?**

You need a General App with OAuth, and the webhook event is `meeting.rtms_started`. That comes from the zoom-rtms skill in the partner-built Zoom plugin of the anthropics/knowledge-work-plugins repository, which calls Zoom Meetings the standard setup for Zoom Realtime Media Streams (RTMS), the service that delivers live meeting media to a backend.

Your backend waits for that start event before it begins handling the stream. To get going, the skill suggests either its SDK Quickstart (`examples/sdk-quickstart.md`) or its Manual WebSocket guide (`examples/manual-websocket.md`).